**Q: My understanding is that a custom skill for Claude has no history, so a bad update can't be undone. Right?**

That is mistaken: custom skills support versioning. According to the Claude Cookbook notebook "Building custom Skills for Claude" (October 15, 2025), versioning maintains a history of changes and enables rollback, and the notebook lists version control among the key benefits of custom skills. Versions appear in two places in its Python code. Upload and listing results report the current version as `latest_version_id`, and each skill entry in a message request has a `version` field:

```python
{"type": "custom", "skill_id": modeling_skill_id, "version": "latest"}
```

In that entry, `modeling_skill_id` is the ID returned when the skill was uploaded. The notebook's combined-skill requests set `version` to `"latest"`.